Better understanding for extraction is the reason the Claude Agent SDK email agent demo gives for one of its model choices. The task in question is pulling a title, date, time, duration, location, attendees and agenda out of an email's subject and body. In the demo's TypeScript types, `context.callAgent` accepts `"opus"`, `"sonnet"` or `"haiku"` as its `model` option. The listener doing this work, the Meeting Request Extractor, sets `model: "sonnet"`.